**Before I start wiring up my own tool layer, which kinds of tools does Claude Managed Agents already include?**

Four groups come built in. Bash runs shell commands in the sandbox, the environment where the agent's work executes. File operations cover reading, writing, editing, and searching files there. Web search and fetch let Claude look things up online and pull content from URLs. MCP servers connect the agent to external tool providers.

Claude Managed Agents, which is in beta, is Anthropic's pre-built agent harness running in managed infrastructure, so you don't build the tool execution layer yourself. During a session, Claude runs these tools autonomously and streams the results back to your application through server-sent events.